Luis, a sales analyst, uses Claude through his company's Team plan. He wants a copy of his own chats, but the privacy page in his settings shows no button for it, even though a friend with a personal account has one.

On Claude Team and Enterprise plans, members can export their own chats only after an organization Owner or Primary Owner allows it. The setting is called "Allow members to export their own data". A member who doesn't see the "Export data" button should ask an owner whether that setting is on.

Luis messages an owner, who turns it on. He can then open Settings > Privacy on the Claude web app or Claude Desktop, click "Export data", and wait for the download link by email.